`SandboxManager.initialize()` in Anthropic Sandbox Runtime (srt) works on Windows as it does on other platforms once the install has been run, and so does the `srt` CLI. On Windows, `initialize()` verifies that the `srt-sandbox` account and the Windows Filtering Platform (WFP) egress fence are live, and it fails with an actionable error if they are not. For programs that manage setup themselves, the package exports install and uninstall as `installWindowsSandbox()` and `uninstallWindowsSandbox()`.